**Where did the logs go? `helm install` for our MCP tunnel on Claude Platform errored out at the very start, and I want to see why before touching anything.**

They're still in the cluster. On Helm, the MCP tunnels setup component (the step that authenticates to the Tunnels API) runs as a pre-install hook Job, and when it fails, the Job is left behind so you can inspect it. Read its output with:

```bash
kubectl logs job/mcp-tunnel-setup -n mcp-tunnel
```

Do this before any cleanup, since a retry requires deleting that Job. Helm doesn't manage hook resources, so the deletion is yours to perform. MCP tunnels on Claude Platform are in research preview.